### A cloud session can't be forked from the CLI

Trying to fork a Claude Code cloud session while targeting it with `--cloud <session-id>` has no effect: nothing opens and no message goes out. What you can do is message the existing session directly with `claude -p "your message" --cloud <session-id>`, leaving the fork option off the command. The option in question is `--fork-session`, and the error it produces in this case is `--fork-session can't fork a cloud session, so nothing was opened or sent.`